`admin` is the Cargo feature that a Rust project turns on to use the Claude Admin API, which manages an Anthropic organization's members, workspaces and API keys. Add the `anthropic` crate with it:

```bash
cargo add anthropic --features admin
```

The Rust SDK's accessors are methods, each written with parentheses, and list parameters come from a type such as `UserListParams`:

```rust
client.beta().organization().users().list(UserListParams::new().limit(10))
```

On that list call, `.auto_pager()` walks every page and `.await` returns one page.